After changing the model name in an old Python script to `claude-sonnet-5-5`, a research assistant named Tomás finds that his request is no longer accepted. The script asks Claude to reason before answering by reserving a fixed number of tokens for that purpose.

The cause is the older form of the extended thinking parameter, `{"type": "enabled", "budget_tokens": N}`. Claude Sonnet 5.5 does not accept it. On this model thinking is adaptive, so the model decides how much to think for each request, and the developer guides it with an effort level in `output_config` in place of the budget.

Tomás replaces the old argument in his Anthropic Python SDK call with these two:

```python
thinking={"type": "adaptive"},
output_config={"effort": "high"},
```

The effort value can be `"low"`, `"medium"`, `"high"`, `"xhigh"` or `"max"`, with `"high"` as the default.